# Questions and answers: why Claude Enterprise roles start with different connector settings

**An older custom role shows "Always allow," but a role created today shows "Needs approval." Is something wrong?**
No. When Anthropic enables connector permissions for a Claude Enterprise organization, each custom role that already exists is seeded with the "All connectors" grant at "Always allow." A role created new defaults to "Needs approval" on every connector.

**Did existing members gain access at enablement?**
They neither gained nor lost any. "Always allow" is the most permissive grant, so at that moment the organization-wide tool policy alone determines each member's effective ceiling. An administrator's first round of configuration narrows access from that baseline.

**How do the two levels differ?**
Both make every tool on a connector available. Under "Needs approval," members confirm each call. Under "Always allow," members can set their own approval to "Always allow."

**Could an administrator miss the default on a new role?**
The create-role flow steps through the Connectors tab, which puts the "Needs approval" default in view before the role is saved. From there a connector can be raised to "Always allow" or lowered to "Blocked."

**Where are these levels changed?**
On the role's Connectors tab under Organization settings > Roles. The list opens with the All connectors row and continues with each connector the organization has added, and every row carries a dropdown for its level.